**Configuration error when constructing a desktop driver**

A desktop driver for Claude's computer use tool fails at construction with a configuration error when it offers `type`, `key`, or `hold_key` and has no approval callback. The error can appear even if you wrote none of those methods, because overriding `execute` is treated as implementing the three of them. Two fixes exist: disable those tools through `configs`, or supply a `confirm` callable. The check belongs to the constructor of `BetaAbstractComputerToolset20260801`, in beta in the Python and TypeScript SDKs.